# What the User Sees and What the Developer Does: Zoom API Errors Compared

The REST API common-errors reference in the partner-built Zoom plugin (anthropics/knowledge-work-plugins) addresses two audiences. Its example function `getUserFriendlyError(error)` turns a Zoom error code into a sentence for the end user through entries such as these:

```javascript
201: 'Your session has expired. Please sign in again.',
4700: 'Permission denied. Please contact your administrator.',
200: 'Too many requests. Please try again in a few moments.'
```

Its common-fixes table, keyed by HTTP symptom, tells the developer what to repair.

| Problem area | Message for the user | Action for the developer |
|---|---|---|
| Expired token | Code 201: "Your session has expired. Please sign in again." | On 401 Unauthorized, check token expiry and refresh the access token |
| Permissions | Code 4700: "Permission denied. Please contact your administrator." | On 403 Forbidden, check scopes and add the required ones in the app config |
| Request volume | Code 200: "Too many requests. Please try again in a few moments." | On a 429 rate limit error, check the request rate and implement throttling |

The rows are paired by theme, and the two numbering systems do not line up exactly. The reference lists code 4700, for instance, under HTTP 401, caused by a token missing scopes.

Two steps of the plugin's diagnostic checklist support the developer column. Verifying authentication means making sure the token is valid and the scopes are present, which bears on the first two rows. Checking rate limits means watching the `X-RateLimit-Remaining` header, which bears on the third. A 400 validation error calls for a different check: the developer examines the request body and confirms its field formats against the docs.